**I assumed the Terminal49 plugin for Claude only looks up shipments that are already being tracked. Is that right?**

No, it goes further than lookups. Its Claude marketplace listing says that Terminal49 helps users "create new tracking requests," so starting to track something new is part of its stated scope. The same listing names three other jobs: finding and monitoring ocean shipments and containers, inspecting routes and transport events, and checking which shipping lines are supported. In the listing's full wording, "Terminal49 helps users find and monitor ocean shipments and containers, inspect routes and transport events, check supported shipping lines, and create new tracking requests."